If a computer-use or coding agent built on Claude Fable 5.1 keeps requesting unrelated items in separate turns, the developer can ask it to gather them into one response. Closing the current Claude API request with a single sentence addresses the behavior: "First privately list what you need next; then request every item that doesn't depend on another's result in this one response." This sentence is the tool-call batching nudge, and it covers only calls that do not need another call's result.